**Q: Can I turn on citations and structured outputs in the same Claude API call? I'd like both as guardrails for my non-promptable product.**

No. A single Claude API request can't use citations together with structured outputs, so choose one for any given request.

Let the shape of the reply decide. When your product can display its own data, use structured outputs and have Claude return values, like product IDs, that your code looks up. When your product answers in sentences, confine Claude to content you control and use citations to check each reply against that content before the customer sees it. Both approaches are output-limiting guardrails for a non-promptable offering.